**A two-block `--message` for text extraction**

`ant messages create` sends a Messages API request from the `ant` CLI, and its `--message` flag accepts a structured value with a `role` and a `content` array. For a scanned PDF, `content` holds a `document` block that carries the file and a `text` block that carries the instruction for `claude-opus-5-6`:

```bash
ant messages create \
  --model claude-opus-5-6 \
  --max-tokens 1024 \
  --message '{role: user, content: [
    {type: document, source: {type: base64, media_type: application/pdf, data: "@./scan.pdf"}},
    {type: text, text: "Extract the text from this scanned document."}
  ]}'
```

The quoted `@./scan.pdf` makes the CLI read the file and inline its contents.